**The audience field and its spelling**

Greta configures identity providers for a publishing house and habitually locks down every field she can. While creating the Google Cloud OIDC provider that Claude's Slack agents will authenticate through, she pauses at the allowed audiences setting.

For a Claude Tag Google Cloud identity connection, allowed audiences should stay at Google's default, which is the provider's own resource name. Google accepts that name with or without a leading `https:`.

Pinning allowed audiences is possible but demands care. Claude sends the name exactly as it was entered in Claude's admin settings, so a pinned audience must use that same spelling. If the name in Claude's settings begins with `https:`, the pinned value must too, and if it was entered without that prefix, the pinned value must omit it. Greta leaves the default in place.